Where does a GitHub organization's Claude Approvals policy live once an admin has changed its setting? The Claude Compliance API activity feed answers with the numeric GitHub ID of the repository holding the policy, or with null if the policy sits in that GitHub organization's own `claude-config`. The value describes the location after the update. It is stored in the optional `github_repository_id` field of the `claude_code_approvals_org_policy_updated` activity, which `GET /v1/compliance/activities` returns.